Search, Performance Max, Shopping, Demand Gen, Display and App campaigns in Google Ads all fall within one component of a Claude marketplace plugin. Beyond those campaign types, the component extends to bidding, audiences, conversion tracking, keywords, negatives, search terms, and ads and extensions. It is called `google-ads`, carries the description "Google Ads with Opus Growth", and is included in the plugin "OG for Google Ads: Manage, Audit & Report".